Mei leads IT at a logistics company with a mix of Windows and Mac laptops. She has been asked to roll Claude out to staff, and she wants to try each new release before employees get it, keep sign-in simple, and decide which add-ons people can use.

The Claude desktop app supports standard enterprise deployment, with MSIX installers for Windows and PKG installers for Mac. Those two formats cover her fleet.

Three controls match her other goals. Organizations can control version updates, testing and approving them on their own timeline. Managed devices get automatic SSO (single sign-on) authentication. Her team can also pre-approve which desktop extensions employees can access; these are locally installed extensions that reach local file systems, browsers, and native applications.